**Plugin-bundled MCP server in Claude Desktop on 3P: which proxy does it use?**

It uses the same single proxy as inference, the one resolved for your inference endpoint. In Claude Desktop on 3P, the agent (the Claude Code engine that runs every session) makes those connections itself. In the Claude tab, that covers remote MCP connections to servers bundled by a marketplace plugin or a user-added plugin. In Code sessions, the inference proxy also carries the agent's web fetches, its plugin installs, and its own remote MCP connections. Web Fetch in the Claude tab and remote managed MCP servers are different: the app makes those connections through the app proxy, which comes from `egressProxyUrl` or `egressProxyPacUrl` if set and from the OS proxy settings otherwise.